Four workspaces of a tax preparation helper must switch from one Amazon S3 bucket to another. The checklist drafted by the team lead reads: clear the old bucket from every workspace on Friday, assign the new one on Monday.

That gap is the problem. These workspaces use customer-owned storage with Enterprise Frontier Safeguards (EFS), a beta feature of Claude Platform. If the old bucket comes off first, new Sealed Safety Data can go to Anthropic-managed storage.

The corrected checklist swaps directly. The team creates and connects the new bucket. Then, in each of the four workspaces, someone selects it under **Sealed Safety Data storage** in the Claude Console and saves. A workspace that also has the old bucket under **Safety Case and Transcript storage** gets the new one there before saving. The old bucket and Anthropic's access stay, because the move doesn't take effect right away.